Claude's connector settings are where a user of Anthropic's sales plugin connects three of its Google tools. The reason for going there is that `.mcp.json`, the file in which the plugin pre-configures specific MCP servers, lists these entries with no URL. The three connectors in question are Gmail, Google Drive and Google Calendar.